For some time, Marcus's logistics company has used the Claude in Slack app. As workspace admin, he hears that something new has arrived and asks whether it sits alongside the app his dispatchers already use or takes its place, and whether he has to do anything.

Claude Tag replaces the existing Claude in Slack app. It is Anthropic's newer way of bringing Claude into Slack as a teammate, in beta for Team and Enterprise customers. Anthropic's announcement of June 23, 2026, said that admins could opt in to migrate within 30 days, so the move was something an admin like Marcus chose to start. Admins setting up Claude Tag pair it with a Slack workspace, grant access to tools, and set a monthly spend limit.